`updateViaUpdatesHost` is a setting for third-party (3P) deployments of Claude Desktop, added in v1.26832.0 (2026-08-06), with a default of `false`. Set to `true`, it makes the app read its update feed from `releases.claude.com`. That host serves only the desktop update check and carries no model API, so a network that blocks `api.anthropic.com` can still receive updates. Installer downloads continue to come from `downloads.claude.ai`.